**A minimal Claude Fable 5.2 request gets `invalid_request_error`**

*One user message, no tools, Claude API. The same call works on Claude Opus 5. Our workspace is under legacy zero data retention, if that matters.*

It matters, and it is the likely cause. Claude Opus 5 and Claude Opus 4.8 are available under legacy zero data retention (Legacy ZDR). Claude Fable 5.2 requires 30-day data retention and isn't available under Legacy ZDR unless Anthropic expressly authorizes it. On the Claude API, a request from an organization or workspace without 30-day retention returns a 400 `invalid_request_error`.

Settle this before any other migration work: either enable 30-day retention for the workspace, or confirm your eligibility with your Anthropic account team.